# Decision guide: cloud session, local session, or Remote Control in Claude Code

Claude Code can run in a cloud session (on a cloud VM, Anthropic-managed by default), in a local session on your machine, or in a local session with Remote Control, which lets you also chat with that local session from claude.ai or the mobile app. Four questions usually settle the choice.

**Does the task depend on your local config, tools, or environment?**
If so, run locally or use Remote Control. Both execute code on your machine, with your local configuration and your machine's network. A cloud session uses the repository only.

**Will you disconnect before the work is finished?**
A cloud session keeps running, and it persists across devices, so you can pick up the result on another one. A plain local session does not continue after you disconnect. Remote Control sits between the two: the work goes on while the session stays open on your machine.

**What shape is the work?**
Cloud sessions are a good match for:

- several independent tasks at once, each with its own session and branch, and no set of worktrees to manage
- a repository you have not checked out, since Claude makes a fresh clone every session
- a well-defined task that needs little steering
- questions about a codebase, such as tracing how a feature is implemented

**Is GitHub in the picture?**
Local sessions need no GitHub, with or without Remote Control. A cloud session requires GitHub for a GitHub repository, unless `claude --cloud` bundles your local repo.